**Our identity provider can put several audiences in one token. Can I list a few in the client assertion for Linked billing to be safe?**

A multi-audience token doesn't meet the rule. The client assertion is the JWT from your identity provider that authenticates your OAuth app to `auth.claude.com`, for example during the code exchange, and it must have exactly one audience. That value is your app's **Expected audience**, shown on the app's **Client authentication** tab. Save the JWT in the file that `CLIENT_ASSERTION_FILE` names. A Python back end can then read it for the `client_assertion` field:

```python
import os
from pathlib import Path

assertion_file = Path(os.environ["CLIENT_ASSERTION_FILE"])
client_assertion = assertion_file.read_text().strip()
```

Linked billing is part of Claude Platform OAuth, a beta whose endpoints, parameters and behavior can change.